**Q: I remember Claude Desktop asking users to approve every single built-in web search unless we set a policy. Is that still how it works?**

That describes versions before 19.9903.0 of Claude Desktop on third-party (3P). In those versions, users get an approval prompt for each search through the built-in `websearch` server, unless the entry in `managedMcpServers` allows the tool:

```json
"toolPolicy": { "web_search": "allow" }
```

From 19.9903.0 on, Claude runs searches in the Claude tab without a prompt by default. Prompts still appear if an administrator sets the tool to `"ask"`. Outside Auto mode, and without the `"allow"` policy, they also appear when `mcpPersistentAlwaysAllowEnabled` is `false` or the user chose **Needs approval**.